The subtitle-timing agent at a film-festival streaming service was halted by its server yesterday, and the developer has been waiting for a cooldown to expire. The agent is still idle a day later.

No timer will bring it back. In self-hosted Claude Managed Agents, an agent paused by risk detection's automatic pause stays paused until an administrator resumes it.

The roles are split. The server sends each new or changed session, along with the agent's setup, to Claude, and Claude sends findings back. Pausing is the server's action, and it happens automatically only when automatic pause is turned on and a check finds three or more high-risk sessions in 24 hours. The way forward is to read the findings, each of which includes a recommended fix, and have an administrator resume the agent.